# Questions about version floors in Claude Code

**I never added `minimumVersion`. Why is it in my settings?**
Claude Code adds it when you switch update channels in `/config` and choose to stay on your current version. Moving from `"latest"` to `"stable"` offers that choice alongside allowing a downgrade.

**When does Claude Code remove it?**
It clears the key when you return to `"latest"` in `/config`.

**How do I follow stable releases without installing anything older than 2.1.323?**
Set the channel and the floor together in `settings.json`:

```json
{
  "autoUpdatesChannel": "stable",
  "minimumVersion": "2.1.323"
}
```

Background auto-updates and `claude update` then follow the stable channel and won't install a version under 2.1.323.

**Does that stop an older version from launching?**
No. `minimumVersion` applies to updates alone. Blocking startup takes `requiredMinimumVersion` as well, a key that works only in managed settings and requires Claude Code v2.1.163 or later. An administrator who wants versions below 2.1.285 to be refused at startup puts this in `managed-settings.json`:

```json
{
  "requiredMinimumVersion": "2.1.285"
}
```

**Can an organization limit versions at both ends?**
Yes. Pairing `requiredMinimumVersion` with `requiredMaximumVersion`, the managed setting for the newest version allowed to start, enforces a range of permitted versions.